**Compatibility sheet: message threads (beta)**

*Purpose.* Message threads give long-running agents a faster time to first token, most of all in long conversations. After the first Messages API request, each request sends only the new messages and leaves the history on the server.

*Models.*

| Family | Supported model IDs |
| --- | --- |
| Fable | `claude-fable-5-2`, `claude-fable-5-1`, `claude-fable-5` |
| Mythos | `claude-mythos-5-2`, `claude-mythos-5-1`, `claude-mythos-5`, `claude-mythos-preview` |
| Opus | `claude-opus-5-6`, `claude-opus-5-5`, `claude-opus-5`, `claude-opus-4-8`, `claude-opus-4-7`, `claude-opus-4-6`, `claude-opus-4-5-20251101` |
| Sonnet | `claude-sonnet-5-6`, `claude-sonnet-5-5`, `claude-sonnet-5`, `claude-sonnet-4-6` |
| Haiku | `claude-haiku-5-5`, `claude-haiku-4-5-20251001` |

Two of these IDs end in a date, `claude-opus-4-5-20251101` and `claude-haiku-4-5-20251001`.

*Platforms.* Four platforms offer the feature, each with beta status: Microsoft Foundry, Claude Models on Google Cloud (Anthropic managed), Claude Platform on AWS, and the Claude API.

*Product area.* This sheet covers the Messages API feature. Claude Managed Agents has session threads, which are something else.

*Data handling.* The feature is not eligible for zero data retention (ZDR). A thread's contents are the conversation, the system prompt and the tools. The API holds them in memory, encrypts them under a server-managed key, and never writes them to durable storage. It deletes them no more than 1 hour after the thread's last use, and that limit applies whatever expiry time the API set for the thread. Turning on message threads has no effect on your use of other features that are ZDR eligible.